**Fields to expect after deleting a pending invite**

Code that parses the result of deleting a pending organization invite through the Claude API will find three fields in the returned object: one for the deleted object type and two that carry the invite's ID. They are named `type`, `invite_id` and `id`, and the last of these is deprecated, so read `invite_id`. This is the response shape of the beta Delete Invite endpoint.